Claude Tag runs `@Claude` in Slack as an organization's shared identity. Two properties define that arrangement: the identity is shared by the organization, and its access is configured by admins. When a channel member tags `@Claude` into a thread and assigns a task, the shared identity is the one that receives it. Claude Tag is a Slack integration for Team and Enterprise plans.